"Without a score, a migration is a matter of opinion" is the reason that a system must be scorable before its subagents are moved into one agent loop with Anthropic's single agent loop kit. Scorable, in the kit's README, does not mean already having an eval, since the baseline step builds one together with the user. It means that someone can state the correct outcome for the common requests and that the system can be run on a test request outside production. The README advises fixing whichever is absent before using the kit.